**I made a fresh beta tool runner with a new system prompt and passed in the old messages. Claude Sonnet 5.6 returned a 400. I didn't touch the messages, so why?**

The likely cause is the old reasoning in those messages. When a tool runner conversation carries over after a change to `system` or `tools`, its earlier `thinking` and `redacted_thinking` blocks become invalid on Claude Sonnet 5.6, Claude Opus 5.6 and several other models, including Claude Haiku 5.5 and Claude Fable 5.2. A new runner means a new message thread (beta server-side conversation storage, the runner's default on supported platforms in SDK releases with the thread helper), and its create request can return a 400.

Leave every `thinking` and `redacted_thinking` block out of the conversation you hand to the new runner. Claude Sonnet 5.6 then responds without that earlier reasoning.